**Printing the standup confirmation after the tool work ends**

A Python calendar agent on the Claude API has left its `while` loop, and the user is waiting for a sentence such as "I've set up your weekly team standup for the next 4 Mondays at 9am with Alice, Bob, and Carol invited." That sentence sits in the most recent `response`, inside its `content` list. Take the earliest block there whose `type` is `"text"` and read its `.text` value.

```python
print(next(block for block in response.content if block.type == "text").text)
```